Security vulnerabilities are the risk that Anthropic's Engineering plugin ties to relying on libraries that are out of date or dependencies that are no longer maintained. Both examples come from the plugin's `tech-debt` skill, which identifies, categorizes and prioritizes technical debt. Of that skill's six categories, the one covering outdated libraries and unmaintained dependencies is named dependency debt.